**`messages` after a `get_weather` call made with thinking**

`messages` in the follow-up Claude API request lists the question, the assistant's `content` as received, and a `user` message with the result. The `thinking` block is included with its `signature` even though its text is empty, and `tool_use_id` repeats the `id` of the call.

```json
{
  "messages": [
    { "role": "user", "content": "What's the weather in Paris?" },
    {
      "role": "assistant",
      "content": [
        { "type": "thinking", "thinking": "", "signature": "EqMBCkYICxIM..." },
        {
          "type": "tool_use",
          "id": "toolu_01CswdEQBMshySk6Y9DFKrfq",
          "name": "get_weather",
          "input": { "location": "Paris" }
        }
      ]
    },
    {
      "role": "user",
      "content": [
        {
          "type": "tool_result",
          "tool_use_id": "toolu_01CswdEQBMshySk6Y9DFKrfq",
          "content": "20°C, sunny"
        }
      ]
    }
  ]
}
```